**All tokens revoked on our Claude Enterprise MCP tunnel. Where's the button to retire the tunnel itself, and can we bring it back next quarter?**

You can't bring it back. Archiving a tunnel is permanent, and it cuts off every cluster and host connected to that tunnel, so settle the next-quarter question before anyone clicks.

If you go ahead, the control is on the tunnel's page in claude.ai, which an Owner or Primary Owner reaches through **Organization settings > Tunnels**. It isn't in the per-token menus you used for revoking. Open the three-dot menu at the top of the page and choose **Archive**. You already have the order correct: tokens get revoked first, since the archive action doesn't revoke them.